The Enterprise Frontier Safeguards (EFS) application in Anthropic's Verification Portal is submitted once for an entire company. It comes from the organization where the company plans to use EFS, which is in beta, or the data retention exemption for Covered Models (models that require data retention). A company that has applied should not repeat the application. Government agencies each file their own.